`indeterminate` can accompany a denial as well as a pause in a Claude Managed Agents `auto` evaluation, where the server evaluates each tool call. Paired with `deny`, this `reason_code` means that the server reached no determination and did not hold the call for approval, for example because the organization is out of credits or at a spend limit. The event fields look like this:

```json
{
  "evaluated_permission": "deny",
  "evaluation": {
    "type": "auto",
    "evaluated_permission": { "type": "deny", "reason_code": "indeterminate" }
  }
}
```

Paired with `ask`, the same code marks a call paused for approval.